A trade-newsletter writer covering wealth management is building a timeline of AI tools for advisors. She finds that Anthropic's launch article lists more partner integrations than she noted when she first read it, and she wants to know which date to print.

The launch date is September 14, 2026. Anthropic originally published its article announcing Claude for Financial Advisors that day, and the article said the advisor plugin was available "today." The product is a suite of connectors and workflow skills designed to help with advisors' research, prep and documentation tasks. Connectors let Claude access custodians, asset managers and wealth technology providers, and skills use that information for specific tasks such as meeting prep.

The longer list has a simple explanation: Anthropic later updated the article to include additional connectors from its partners. She can print September 14, 2026 for the launch and note that the connector list was updated afterward.